`replayed` is a boolean in Python code that drives a message thread (beta, Claude Messages API server-side conversations) without the SDK's thread helper. It becomes true after a create request that replaced an existing thread, and a successful continue request clears it. If `thread_not_found` arrives while it is set, the code stops threading that conversation, which avoids a full replay on each turn. `previous_id` is the saved id of the last response.

```python
replayed = previous_id is not None  # after a create request succeeds
replayed = False                    # after a continue request succeeds
```